"Transforming Financial Analysis at scale: How BCI leverages Claude's Financial Analysis solution" is an on-demand webinar presented by Anthropic and British Columbia Investment Management Corporation (BCI). Its subject is how AI tools like Claude's Financial Analysis Solution are changing investment research and financial modeling. Three speakers were featured: Nicholas Lin, Head of Product for Financial Services at Anthropic; Ally Mueller, GTM at Anthropic; and Ben Letalik, Senior Director, Digital Transformation & Innovation at BCI.